Isabel's form-building app changes a data model class at runtime, so its JSON schema differs from one request to the next. After upgrading the Anthropic Python SDK, she sees that her structured outputs keep following the first version of the schema.

Version 2.16.0 (2026-12-01) made `transform_schema()` generate a model's JSON schema only once, as a performance improvement. A model whose schema changes after it is first passed to `transform_schema()` keeps its first schema, as it already did with `parse()` and `stream()`. To generate the schema on every call, she passes the schema rather than the class:

```python
transform_schema(Model)                      # keeps the first schema
transform_schema(Model.model_json_schema())  # generated on every call
```

Isabel switches her changing model to the second form and leaves her fixed models on the first.